A Compliance Access Key and an Admin API key are both accepted for reading the Activity Feed of Anthropic's Compliance API. The key type alone is not sufficient: whichever one is used has to carry the `read:compliance_activities` scope. The requirement is the same whether the integration consumes the feed by window polling or by cursor-driven incremental reads.